**Why progress updates merge and first running results don't**

Progress updates and first running results get opposite treatment when a new async result lands in the same `user` message after a left-out Claude response. A progress update, a late result with partial output, becomes one block holding both outputs and the new result's `status`. Phrases like "so far" can remain, since the Claude API tells Claude a late result's `status`. With a first running result and a final result, the API accepts one block containing both texts, but wording that says the work is still running can lead Claude to call `wait` and not report the outcome.